Jamal, a junior cloud technician, mistypes the national-cloud setting while building a Claude manifest for Outlook, and the build stops with an error. After fixing the typo, he finds it still refuses because he gave no app ID.

Both refusals are intended. The `build-manifest.mjs` script in the claude-for-msft-365-install plugin enforces the same `graph_cloud` rules that the Claude Office add-in applies at load. An unrecognized value is a hard error; the accepted values are `global`, `us-gov-high`, `us-gov-dod` and `china`. Any non-global value also requires `graph_client_id`, the ID of the tenant's own Entra app. Without one, sign-in fails with an opaque AADSTS700016.

Jamal has one more file to update. `graph_cloud` also governs the Entra SSO authority for Word, Excel and PowerPoint, which share the auth path, so when it is set it belongs in the `office` manifest too.